Three months of fees on a USD 2,400/year subscription come to USD 600. Under a clause capping vendor liability at fees paid in the three months before a claim, that is the most a customer could recover if a breach at the vendor exposed its clients' data, whatever the real damages were. For a consulting firm that handles client information, such a cap is judged inadequate and listed as the first red flag in the SaaS example for the contract-review skill of Anthropic's Small Business plugin.